`container`, in the context of a manual tool loop written with the Claude Go SDK, names something a Messages API response may carry and your loop has to remember. After any response has a container, its ID must be sent on each request that follows. The rule covers re-sent requests too, such as the one that resumes a turn stopped with `pause_turn` (`anthropic.StopReasonPauseTurn`, a server-side tool at its iteration limit). Until some response has a container, there is no ID to send.